The only developer at a boutique investment research shop has a key that reads Claude Enterprise spend limits and wants to learn whose limits are worth checking. The place to start is the cost endpoint of the Usage and Cost Analytics API, which reports the organization's spend across a date range and can group it by member. For the members it surfaces, `GET /v1/organizations/spend_limits/effective` in the Spend Limits API (Claude Enterprise organizations only) shows the limit that applies to each.

Her key needs another scope for this, because the cost endpoint also requires `read:analytics`. One Admin API key can serve both APIs if it has the scopes of every API it calls: here `read:analytics` and `read:spend_limits`, plus `write:spend_limits` to change caps. The primary owner selects these scopes when creating the key in claude.ai.